Web fetch, memory and tool search are available to Go developers as ready-made structs, in addition to web search, bash, text editor and code execution. In the Anthropic Go SDK, memory is `MemoryTool20250818Param`. Tool search comes as `ToolSearchToolRegex20251119Param` or `ToolSearchToolBm25_20251119Param`, each requiring an explicit `Type`. Fetching uses `WebFetchTool20260318Param`, which skips its cache when declared like this:

```go
&anthropic.WebFetchTool20260318Param{
    UseCache: anthropic.Bool(false),
}
```